**Which message types does the Go tool runner take?**

*Q: Experienced with the Claude Go SDK, first time using its tool runner. Can I build the opening user message with the non-beta types?*

Use the Beta-namespace ones, whose names carry `Beta`. The tool runner in the Anthropic Go SDK is a beta feature, created with `client.Beta.Messages.NewToolRunner`, and the messages you give it form a `[]anthropic.BetaMessageParam`:

```go
messages := []anthropic.BetaMessageParam{
    anthropic.NewBetaUserMessage(anthropic.NewBetaTextBlock("What's the weather in Paris?")),
}
```

`anthropic.NewBetaTextBlock` wraps the text, and `anthropic.NewBetaUserMessage` turns that block into a user message. Assign the slice to the `Messages` field of `anthropic.BetaMessageNewParams`, which goes in the `BetaMessageNewParams` field of `anthropic.BetaToolRunnerParams`.